An attribution line from `prefix_diff.py`, the Python script that diffs consecutive captured Claude API requests, accompanies each `MISMATCH` and points to the edit that threatens preserved thinking on models such as Claude Sonnet 5.5. It gives the site and the first changed character and quotes the content; removals are given by index:

```text
tools: lookup_order description changed at char 23: "...order by id." -> "...order by id. Today is 2026-09-02."
messages[1..2] removed (assistant, user)
```

Because these lines quote changed content, the script's output is not safe to share.